`CreateAuthService` and `CreateMeetingService` are the global functions that create the top-level singleton services of the Zoom Windows Meeting SDK, as listed in the Zoom plugin's architecture guide in Anthropic's knowledge-work-plugins repository. The first produces an `IAuthService`, which covers JWT and user login. The second produces an `IMeetingService`, which covers joining, leaving and access to features. Each takes the address of a pointer:

```cpp
IAuthService* authService;
CreateAuthService(&authService);

IMeetingService* meetingService;
CreateMeetingService(&meetingService);
```